Someone asking whether Anthropic acts as a data processor or a data controller first needs to know which kind of product is in use. A person on Claude Free, Pro or Max, including one who runs Claude Code from an account on those plans, is using a consumer product, and Anthropic addresses consumer products separately. The arrangement in which the customer controls its Users' data and Anthropic processes it as instructed belongs to the commercial side of the lineup, meaning products such as Claude for Work and the Anthropic API.